Answering a question with a function that runs in the developer's application takes a round trip in the Claude API. Claude first replies with at least one `tool_use` block; the application then executes the operation, a weather lookup for example, and returns the output as a `tool_result` in a follow-up request so that Claude can reply. The response that begins this client tool exchange is marked `stop_reason: "tool_use"`.